Over the weekend, Lucía reorganized her projects directory. On Monday the **Code** tab in Claude Desktop greets her with `Failed to load session`.

That message has three possible causes. The folder selected for the session may no longer exist, which is the first thing Lucía suspects after moving things around. The Git repository may require Git LFS, a tool that has to be installed separately, when it isn't on the machine. Or file permissions may be blocking access.

Two remedies are worth trying: select a different folder, or restart the app. Lucía clicks the project folder control, picks the project at its new location, and keeps the restart in reserve in case the message comes back.